A developer on a slide-generation product tries to create the link that a customer uses to apply to Anthropic for zero data retention (ZDR). The call comes back with a `404`. He copies the customer's ID again, confirms that it's correct, and gets the same result.

On Claude Platform, when creating an enrollment link returns a `404` and the user profile ID is right, the vendor checks two things:

- The vendor accepted the Platform Zero Data Retention terms in the Verification Portal. The Enterprise Frontier Safeguards terms don't replace them.
- The organization is set to **Customer use**.

Access can take a few minutes, so if his admin accepted the terms moments ago, he should wait briefly and try again. If both checks pass and the error continues, he asks the account team.